Adding test sign-in to a running self-hosted Claude Managed Agents stack means restarting it under Docker Compose with a second Compose file. First confirm that nothing is using port 8080 and that the stack holds only throwaway data, because the mock sign-in provider gives an administrator's token to whoever reaches it. Then go to your `docker compose` terminal:

```bash
export COMPOSE_FILE=docker-compose.yml:docker-compose.oidc.yml
docker compose up --build -d
```

Other terminals don't inherit the setting. Any new one used for `docker compose` needs `COMPOSE_FILE` exported again.